An IP paralegal named Tomás starts setting up the `ip-legal` plugin while working inside a project folder. His brand guidelines and letter templates sit in Downloads and Dropbox. Will Claude be able to open them?

Possibly not, and the plugin's setup skill checks for this. In anthropics/claude-for-legal, the cold-start-interview skill includes an install scope check that comes before the orientation. If Claude notices that the working directory is inside a project rather than the home directory, it warns once that the plugin may be project-scoped, meaning it can read only files in that directory.

Claude then asks Tomás to confirm one of two choices before going on. He can continue with project scope and move his files into the folder, or he can pause and reinstall user-scoped as described in QUICKSTART.md. Had he started from his home directory, Claude would have skipped the check silently.